Before a technical call, a solutions engineer sees that her contact has been reading help articles and signing in to the product. Knowing that both happened tells her little, and she wants to know what detail to pull. The Common Room plugin's Contact Signals Interpretation Guide, found in the plugin's contact-research skill, gives an interpretation and a follow-up step for each of these activity signals.

A documentation page visit means the contact is researching a specific area, so the guide says to note which pages were visited. The pages identify the area in question. A product login means the contact is an active user, and the guide says to check frequency and recency: how often the person logs in and how recently they last did. She therefore lists the pages her contact opened and looks up the login pattern before the call.